Output from a running-plan generator reads as one run-on paragraph: Claude's notes about weekly mileage flow straight into the actual plan. The developer, who streams a summary of Claude's thinking from `claude-opus-5-6` through the Claude API's Python SDK with `thinking={"type": "adaptive", "display": "summarized"}`, has been guessing the boundary by searching for the word "Week".

The stream already marks the boundary. A response is made of content blocks, and each one opens with a `content_block_start` event. That event carries `event.content_block.type`, with values such as `thinking` for the reasoning summary and `text` for the answer. Printing it gives a heading:

```python
for event in stream:  # from client.messages.stream(...)
    if event.type == "content_block_start":
        print(f"\n[{event.content_block.type}]")
```

Runners then see `[thinking]` above the summary and `[text]` above the plan. When Claude skips thinking, which it may do, the first label printed is `[text]`.